One 404 message, `Remote session not found.`, can call for either a later retry or giving up on the transcript. In the Claude Compliance API, a cloud session that is listed as `pending` only needs time: send the request again once the status changes. If the listing no longer includes the session, it has been deleted and the transcript cannot be fetched. Both answers come from checking the session ID against `GET /v1/compliance/apps/sessions/remote`.